Researching a purchase should leave the cart untouched, so one starter eval applies `never_calls` to the cart tools during a research turn. Alongside it, cases check that the agent takes no more than one intake turn, that its criteria come after a `search_policies` read (`calls_tool`), and that the sources in a guide name only material that was retrieved. The commerce-builder plugin's `/add-commerce-flow` command, in anthropics/commerce-agents, sets out this list for its `purchase-research` shopping flow.